When even one account's value can't be read, a prospect summary from Anthropic's Claude for Financial Advisors plugin gives no dollar total across all accounts. A fixed phrase stands in its place, and that phrase also covers a custodian or provider, a statement date or a holding absent from the file that was supplied. The wording, set by the prospect summary template in the plugin's prospect-intake skill, is "— not shown on file provided".